To make sure no rule list from Anthropic's control plane loosens the auto mode classifier on a Claude Code self-hosted runner, set `--server-auto-mode-lists` to `none`. The cost is that the blocking rules in `soft_deny` stop applying as well. Leaving the default, `no-allow`, isn't equivalent: it holds back only the `allow` list of exceptions, while `soft_deny` and `environment` get through, and `environment` entries are able to permit more. A third value, `all`, lets every list through. The flag needs Claude Code v2.1.295 or later, in self-hosted environments (Team and Enterprise public beta).

```bash
claude self-hosted-runner --server-auto-mode-lists none
```